**Command to build a Claude Office add-in manifest where the gateway accepts the user's Entra token?**

Run `build-manifest.mjs` from the `claude-for-msft-365-install` plugin, substituting your own gateway URL and GUIDs:

```bash
node "${CLAUDE_PLUGIN_ROOT}/scripts/build-manifest.mjs" office manifest.xml \
  gateway_url=https://llm-gateway.your-org.example \
  entra_sso=1 \
  graph_client_id=<client-app-guid> \
  entra_scope=api://<resource-app-guid>/access_as_user \
  gateway_auth_source=entra
```

The `office` argument selects the template shared by Excel, Word and PowerPoint, and `manifest.xml` is the generated file. `entra_sso=1` makes the add-in acquire an Entra token at startup, `graph_client_id` names the client app, and `entra_scope` names a scope on the resource app. `gateway_auth_source=entra` makes that access token the gateway credential. This setup assumes the gateway already validates the `aud` and `scp` claims of Entra JWTs.